Before launch, the author of an open-source license scanner asks whether her agent can clone from Bitbucket and contact Docker's registry without opening the whole internet.

A Claude Managed Agents (beta) cloud environment can do that with `limited` networking and `allow_package_managers` set to `true`. Along with language registries, that flag opens two groups from a list Anthropic maintains and can change:

- Code hosting: `github.com`, `api.github.com`, `codeload.github.com`, `raw.githubusercontent.com`, `objects.githubusercontent.com`, `release-assets.githubusercontent.com`, `gitlab.com` and `bitbucket.org`.
- Containers: `registry-1.docker.io`, `auth.docker.io`, `production.cloudflare.docker.com`, `download.docker.com` and `ghcr.io`.

Access is not download-only. The environment approves hosts rather than operations, so the sandbox can also send uploads, such as a `git push`, using any credential the command supplies. Since the scanner reads other people's repositories, a prompt injection there could use these hosts to copy files out.